One developer may want to be walked through Claude federation setup for an AWS workload, while another wants to send the configuration as API requests. Both end up with a registered issuer, a service account, and a federation rule for Workload Identity Federation (WIF), built from the same values. The walkthrough lives on the Claude Console's Workload identity page, `platform.claude.com/keys/workload-identity`, behind **Connect workload** and the **AWS** tile. The request-based option is the Admin API.